A data scientist at a biotech start-up ranks candidate binders by interface error. She asks whether another score derived from the same prediction output would pick out real binders more reliably.

One candidate is ipSAE, an interface-restricted pTM computed from the PAE (predicted aligned error) matrix, for which higher is better. The thresholds reference of Anthropic's binder-gauntlet skill, citing Dunbrack (bioRxiv 2025) and Overath et al. (bioRxiv 2025), reports that across 3,766 lab-tested designs AF3 ipSAE_min gave 1.4× the average precision of ipAE.

Two qualifications come with that figure. ipSAE is best combined with physics descriptors, and its performance varies by target. The reference gives no cut-off for ipSAE, so its general rule applies: report the value and compare it to controls or reference proteins.